**Audit and undo for agent memory: build it myself or is it there?**

It's there. Memory versions are the audit and rollback surface for memory stores in Claude Managed Agents (beta). They are immutable snapshots, one per mutation, with three operations under `/v1/memory_stores/{memory_store_id}/memory_versions`:

- ListMemoryVersions: `GET` on that path, newest first.
- GetMemoryVersion: `GET .../{version_id}`, which includes the full `content`.
- RedactMemoryVersion: `POST .../{version_id}/redact`, which clears `content`, `content_sha256`, `content_size_bytes` and `path`.

None of the three is itself a restore call. To roll a memory back, read the earlier `content` with GetMemoryVersion and write it with UpdateMemory (`POST /v1/memory_stores/{memory_store_id}/memories/{memory_id}`). An archived store can't be written to. Raw HTTP requests need the `agent-memory-2026-07-22` beta header.